The `streamIdleTimeout` option controls how long a started stream may go without data before the Anthropic PHP SDK fails it. The default is 5 minutes. Its value is a number of seconds, set through `RequestOptions::with(...)` on the client or per request, just as the `timeout` option is.

```php
use Anthropic\RequestOptions;

// Fail a Claude API stream after 120 seconds with no data
$client = new Client(requestOptions: RequestOptions::with(streamIdleTimeout: 120));
```